To prove that an Azure Kubernetes Service (AKS) pod can reach Claude through Entra Workload Identity, run this Python SDK sample inside a labeled pod. The SDK trades the Microsoft Entra token for an Anthropic one through Workload Identity Federation. That exchange has succeeded when it returns `200` with `expires_in` (seconds) and an `access_token` starting with `sk-ant-oat01-`. `<APP_ID>` is the client ID of the app registration that represents the Claude API audience.

```python
import os
from pathlib import Path

import anthropic
import requests
from anthropic import WorkloadIdentityCredentials


def fetch_entra_token_via_federation() -> str:
    federated_token = Path(os.environ["AZURE_FEDERATED_TOKEN_FILE"]).read_text()
    response = requests.post(
        f"https://login.microsoftonline.com/{os.environ['AZURE_TENANT_ID']}/oauth2/v2.0/token",
        data={
            "client_id": os.environ["AZURE_CLIENT_ID"],
            "grant_type": "client_credentials",
            "scope": "api://<APP_ID>/.default",
            "client_assertion_type": "urn:ietf:params:oauth:client-assertion-type:jwt-bearer",
            "client_assertion": federated_token,
        },
        timeout=5,
    )
    response.raise_for_status()
    return response.json()["access_token"]


client = anthropic.Anthropic(
    credentials=WorkloadIdentityCredentials(
        identity_token_provider=fetch_entra_token_via_federation,
        federation_rule_id=os.environ["ANTHROPIC_FEDERATION_RULE_ID"],
        organization_id=os.environ["ANTHROPIC_ORGANIZATION_ID"],
        service_account_id=os.environ["ANTHROPIC_SERVICE_ACCOUNT_ID"],
        workspace_id=os.environ.get("ANTHROPIC_WORKSPACE_ID"),
    ),
)

message = client.messages.create(
    model="claude-opus-5-6",
    max_tokens=1024,
    messages=[{"role": "user", "content": "Hello from Azure"}],
)
print(next(block.text for block in message.content if block.type == "text"))
```